**Q: I want an alarm that fires when a Claude request has no matching KMS call. Good idea for an EFS workspace using our own key?**

That alarm would fire on normal behavior. With Enterprise Frontier Safeguards (EFS, beta) on Claude Platform on AWS, CloudTrail starts showing `Encrypt` or `Decrypt` calls on a customer-managed key after the key takes effect, but there isn't one call for each request, so the two counts won't line up.

The caller's identity is the thing worth checking. Your key policy allows the AWS service principal `aws-external-anthropic.amazonaws.com`, and any call made from outside your team should carry that value in `userIdentity.invokedBy`. If a different caller appears, get in touch with your Anthropic account team.